A records clerk at a small insurance office does all of her work on a Windows desktop and already chats with Claude in the evenings about spreadsheets. She wonders whether Claude could do more than give advice and actually work with the computer in front of her.

Windows-MCP addresses that question. It is a plugin listed in the Claude marketplace at claude.com/marketplace/plugins/windows-mcp, where it is described as an "MCP Server that enables Claude to interact with Windows OS." An MCP server is a program that offers a set of tools to an AI model, and the tools in this one act on the Windows operating system. The clerk finds the Windows-MCP page in the marketplace, where an Add to Claude link appears beneath that description.